A site reliability engineer hopes to stand up the infrastructure for Claude apps gateway on AWS today and finish the gateway's settings tomorrow. The Terraform module in `examples/gateway/aws/terraform` of anthropics/claude-code does not allow a half-finished config.

The gateway config file, `../gateway.yaml`, has to exist and be fully filled in before she applies. From the `terraform` directory she first copies the template:

```bash
cp ../gateway.yaml.example ../gateway.yaml
```

She then replaces every `REPLACE_ME` placeholder. Terraform reads this file, and a precondition enforces that no `REPLACE_ME` remains in it.

Her filled-in copy stays out of version control: `gateway.yaml` is gitignored, and the committed file is the template, `gateway.yaml.example`, which is AWS-shaped with a Bedrock upstream and an Okta identity provider.